During a live product launch, a marketing manager asks what a teammate posted in the launch channel a moment ago. A Slack search for it comes back empty, although the manager watched the message appear.

The slack-search skill, which ships in the partner-built Slack plugin in the GitHub repository anthropics/knowledge-work-plugins, warns about exactly this: "Search is not real-time." Very recent messages, those from the last few seconds, may not appear in search results. An empty result for something just posted therefore does not show that the message is missing.

The skill's remedy is to use `slack_read_channel` for the most recent messages. In the manager's case, reading the launch channel with that tool is the recommended way to see the teammate's post, since the search may not include it yet.